**Q: Keyboard controls for the running forks list in Claude Code? Also, why does `x` sometimes just type an x?**

Forks, which are subagents that inherit the conversation so far, appear in a panel below the prompt input. These keys control it:

| Key | Action |
| :- | :- |
| `↑` / `↓` | Move between rows |
| `Enter` | Open the selected fork's transcript and send it follow-up messages |
| `x` | Stop a running fork, or dismiss the row of one that's no longer running |
| `Esc` | Return focus to the prompt input |

The `x` key types into the prompt on two rows: the main session row, and the row of the fork whose transcript you opened with `Enter`. That is what you were seeing.